**Question:** In the embeddings-based tool search from the Claude Cookbook, which tools does Claude start with? I figured a few common ones plus the search tool.

**Answer:** Just one. In the Python recipe "Tool search with embeddings" (November 24, 2025), which runs on `claude-sonnet-5-5`, the only tool provided to Claude initially is `tool_search`, a meta-tool that finds other tools from a natural-language description. Every other tool in the eight-tool demo library, such as `get_weather`, `get_stock_price` and `convert_currency`, is discovered through it. The reason is scale: providing all definitions upfront consumes the context window, increases latency and cost, and makes the right tool harder to find, which becomes impractical beyond about 100 tools. The recipe reports that on-demand discovery cuts context usage by 90% or more.